# Planning exercise: spending four breakpoints in a browser use and web search agent

A Claude API request may contain at most four cache breakpoints, set with `cache_control`. Consider a price-comparison agent that uses the browser use toolset, uses web search (a server tool), and changes `tool_choice` late in the conversation. Its author drafts a list of places to mark.

**Idea 1: a marker inside a browser member's `configs` entry.** This is ruled out. The browser use and computer use toolsets don't accept `cache_control` there, because their members load together as one definition. The marker moves to the toolset entry.

**Idea 2: markers on all three `tool_result` blocks of a batch action.** The API accepts markers on a turn's member `tool_use` or `tool_result` blocks, but each takes effect at the end of the batch. Three markers would consume three of the four allowed while producing one effective breakpoint. The plan keeps a single marker per turn at most.

**Idea 3: a marker ahead of the `tool_choice` change.** This one is worth considering. Varying `tool_choice` invalidates the messages cache, and placing breakpoints before the variation point is the suggested approach.

**Idea 4: caching web search results inside the loop.** The API handles this itself. Because the request already has a marker, a breakpoint is placed automatically on each server tool result before the agentic loop's next iteration, so later iterations of the request read the accumulated prefix from cache. A request with no markers would not get this.

**Reading the results.** Suppose the author gives every marker a 1-hour TTL (time to live). The response `usage` can still list tokens in `cache_creation.ephemeral_5m_input_tokens`, since the automatic breakpoint always uses the default 5-minute TTL.